The scope warning in the written-consent skill of Anthropic's corporate-legal plugin (anthropics/claude-for-legal) says: "For major one-off actions, outside counsel review is prudent regardless of what this skill produces." It lists what counts as such an action: M&A transactions (asset purchases, stock purchases, mergers, investments), financing rounds, equity issuances to new investors, change-of-control provisions, dissolution or winding down, and material real estate transactions. The list ends with any action that will be scrutinized in a subsequent due diligence process.